**My plan: read a plugin's `description` from the API and write it into the manifest of the next upload. Safe round trip?**

Not always. The `description` that the Claude Enterprise Plugins API returns is not guaranteed to be the manifest's text. It can be the full description of one of the plugin's skills instead, and then it can run past the 500 characters that an uploaded manifest allows. It can also differ from what `.claude-plugin/plugin.json` says in the files you download.

If you want the manifest's own wording, download the version's archive with `GET /v1/organizations/plugins/{plugin_id}/versions/{version}/content` and take the description from `.claude-plugin/plugin.json`. If you do reuse the API value, check its length against 500 first.